Lena maintains two repositories at a telehealth company: a public SDK and a private scheduling service. Her Claude Enterprise organization runs under the unified HIPAA configuration, with Claude Code cloud sessions turned on. A session finishes its edits, but its push to github.com is refused in both repositories.

Under this configuration a push is refused for either of two reasons: the repository is public, or no Claude GitHub App installation that the organization linked under **Git providers** covers it.

The first reason explains the SDK. For the private service, the GitHub organization must be linked at **Organization settings > Git providers** while GitHub is on under **Connectors**, by someone who is an owner of that GitHub organization. The Claude GitHub App must be installed there with access to that repository. The Business Associate Agreement doesn't cover data that leaves through GitHub.